**Q: We want changes in one directory to need two sign-offs and have something tell us who's still missing. Can Claude Ship handle that?**

That is what Claude Approvals is for. It's a Claude Ship check, in public beta on Team and Enterprise plans, that tests each GitHub pull request against an approval policy and reports who still has to approve. You write the policy yourself, in a file such as `.claude/approvals.yml`. The policy can set how many people must approve changes to a given path, which covers your two-sign-off directory, and it can say where Claude is allowed to post an approving review. For the check to block a merge, you have to make it a required check in GitHub, and in observe mode it normally doesn't block.